**When "Network is unreachable" means success**

Seeing `OSError: [Errno 101] Network is unreachable`, or a timeout, together with a non-zero exit code is the passing result when an agent pod tries to connect to `example.com:443` in the Claude Agent SDK Kubernetes hosting cookbook. That failure shows Calico discarding routes to every destination other than the egress proxy. A failed connection alone doesn't show that the allowed route works; that half was already demonstrated when a curl call to the gateway came back with model output. The cookbook treats that call as the positive control for its egress-lockdown verification.